**I built a skill in claude.ai and shared it with two teammates. If I remove it from my own list, they keep their copy, right?**

No. When the skill is one you created or uploaded yourself, removing it in claude.ai or the Claude desktop app deletes it, and everyone you shared it with loses it as well. Your two teammates would no longer have it.

If there's any chance you'll want it back, save a copy first: open the skill, open the menu at the top of its page, and select **Download**. That gives you a copy you can upload again later. Only then choose **Remove** or **Delete**.